Some responses from a flight-rebooking agent on Claude Sonnet 5.5 include long reasoning, and others include none. The developer, who runs adaptive thinking (the model's default mode, where Claude decides when and how much to think), suspects a bug. The pattern matches how the effort parameter works in the Claude Messages API. With `output_config.effort` at a higher level, Claude Sonnet 5.5 is quicker to think and thinks for longer. At a lower level it may answer simpler problems with no thinking at all. One case ignores the level: inside a tool-use loop, a follow-up request that only processes tool results can skip thinking at any effort. Raising effort will therefore bring more reasoning to a tangled multi-leg itinerary, but the turn that merely reads back a seat-availability result may still contain no thinking block.